**I keep three terminals open with `--worktree` so my Claude Code sessions stay isolated. How does that translate to Claude Desktop?**

Both halves of that setup have a Desktop counterpart. In the Claude Code CLI, running multiple sessions means opening separate terminals, and the `--worktree` flag provides session isolation. In the Code tab of Claude Desktop, each session is a tab in the sidebar, so your three parallel sessions live in one window. For isolation, Desktop lets you run a session in its own worktree.